**Subagent background commands: time limit removed**

Background commands started by subagents in Claude Code used to have a one-hour time limit. Claude Code 2.1.260 (September 3, 2026) removed it. From that release, a background command launched by a subagent ran until it exited or was stopped, which matched how background commands in the main session already behaved.